A nonprofit's chief operating officer wants a total ceiling on Claude spending, a separate budget for the research team, and a tighter cap for one heavy user. So far she has tracked all three by hand in a spreadsheet.

Claude Enterprise plans offer hierarchical spend limits at exactly those three levels. The organization level covers the entire Claude Enterprise org, group controls cover groups with role-based access controls (RBAC), and the individual level covers a specific user. The Primary Owner or an Owner sets each one. Limits cascade, so a user can never exceed the org-level limit. She should implement limits at all three levels while choosing the organization figure carefully, because all accounts lose access to Claude Enterprise once that limit is hit.